Triage that has to happen every night doesn't need an outside timer that calls `sessions.create` at the right moment. Claude Managed Agents (beta) can hold the cadence itself: the developer supplies a cron schedule once, and each firing starts its own session with nobody triggering it. Hourly monitoring and weekly compliance scanning follow the same pattern, because they also recur at known times. The feature that covers this is the scheduled deployment, available under the beta header `managed-agents-2026-04-01`.